A Claude Enterprise member can end up with unlimited spend when they have no individual limit and no default exists at the group, seat-tier, or organization level. Where such a default does exist, a member without an individual limit inherits it. These are the two possible outcomes of clearing a per-user override, which the Spend Limits API does with `DELETE /v1/organizations/spend_limits/{spend_limit_id}`.